**Which setting tells me the default runner pool for Claude Code cloud sessions?**

Look for `claude_code_default_worker_pool_id` in the `settings` array that the Compliance API returns from `GET /v1/compliance/organizations/{organization_id}/settings`. That endpoint reports an organization's effective settings, meaning the state actually enforced after all policies are applied. The entry has `type: "string"`, and its value is the ID of the default pool of self-hosted runners used for Claude Code cloud sessions. In the admin console it corresponds to "Default environment".

A null value means nothing is configured, which is how every string-typed setting in this response behaves. Don't confuse it with `claude_code_default_worker_environment_id`, which sits under the same "Default environment" admin setting but holds the ID of the default environment instead of a runner pool.